The `type` field on a content block is the reliable way to find text in a Claude Fable 5.2 Messages API response. `thinking` blocks are placed first, so index 0 can't be assumed to hold the answer. The pattern to replace is positional access:

```text
content[0].text
```

Filter the content for blocks whose `type` is `text` instead. The change matters most for code that ran on Claude Opus 5 with thinking disabled, because thinking is always on for `claude-fable-5-2`.